**Q: We let a long Claude Haiku 5.5 chat grow untouched, since prompt caching makes old turns cheap. What is that costing us compared with compacting?**

In Anthropic's October 21, 2026 test, leaving compaction off was the most expensive choice even with the 5-minute cache on. Each Claude Haiku 5.5 session on the Messages API ran 45 requests, and compaction at a token threshold summarized the conversation when the prompt reached the trigger.

| Setting | Cost per session |
| --- | --- |
| No compaction | $0.729 USD |
| 150,000-token trigger (default) | $0.272 USD |
| 90,000-token trigger | $0.082 USD |
| 50,000-token trigger | $0.075 USD |

Read these with one caveat: the conversation text was filler, so the summaries were short, at 184 to 640 output tokens.